# Questions and answers: distributing a Claude-built PDF form and gathering replies

*An event organizer's questions about interactive PDF forms, the fillable documents that Claude creates in chat.*

**What do attendees use to fill out the form?**
Any PDF reader can open it. Attendees type by clicking into a field, choose options from dropdowns, and mark checkboxes.

**Where do their answers go?**
The answers save with the PDF itself when the attendee completes it. The attendee can then send that file back.

**Some attendees read Spanish. Can they get their own version?**
Yes. Claude can translate a form for global audiences. This prompt asks for a translation that leaves the design alone:

> Create a Spanish version of this registration form, translating all labels and dropdown options while keeping the same structure and design.

**Is translation the only kind of adaptation?**
No. Claude can also customize a form for different user groups or modify it for a specific event.

**How can a pile of returned PDFs become something readable?**
Upload the completed forms to Claude and ask for a spreadsheet, which gives a quick overview of responses and cumulative totals. An example request:

> Extract all the data from my completed registration forms and create an Excel spreadsheet with one row per attendee and columns for all form fields. Include a summary tab showing response distributions and totals.

In that workbook, each attendee occupies a row, each form field has a column, and the summary tab holds the distributions and totals.